**`data_controls.retrieve` and the `active` status**

`data_controls.retrieve` in the Python SDK returns the saved bucket and key settings for a Google Cloud project that calls Claude with Enterprise Frontier Safeguards (EFS, in beta). Once a platform saves those settings, Anthropic checks each bucket and key, which usually takes about half an hour. Retrieve the settings until each one has the status `active`. If a check fails, fix what the response names and save the settings again.

```python
project_number = "123456789012"

client = anthropic.Anthropic()

controls = client.beta.organization.providers.google.projects.data_controls.retrieve(
    project_number
)

print(controls)
```